**Q: Doesn't Claude see my `max_tokens` value and plan a shorter reply to fit?**

It doesn't. On the Claude API, `max_tokens` caps a single response without the model knowing, so a lower value gives the model no reason to economize. When a turn needs more room than you allowed, it gets cut off. That turn is discarded, and you are still billed for the tokens it generated.

The control to reach for is effort, the parameter that governs how much thinking, tool calling, and self-verification the model does. The model can see effort, and lower effort usually generates fewer tokens. Since billing covers tokens generated rather than the cap itself, leave `max_tokens` roomy and test a lower effort level on your own tasks to check the accuracy cost.